**The system prompt in Anthropic's agent-sdk-workshop is fixed, isn't it? I remember it being baked into the agent code, so I figured I shouldn't touch it in the warmup either.**

That was true of the guided demo, where the system prompt for the company-briefing agent was locked inside `agent.py`. It is not true of the `00-warmup` breakout. There the prompt is exposed as `SYSTEM_PROMPT`, and rewriting it is one of the suggested steps of the exercise. Editing the system prompt directly is part of how the breakouts are configured, alongside picking tool categories in `TOOL_CATEGORIES` and sub-agents in `SUBAGENTS`. Change the text however you like, then run `./workshop breakout 00-warmup` to try your version.